**Rendered content in, raw DOM source out**

To stop text that a page hides from getting into Claude's input, have your executor read what the page actually renders: visible text or the accessibility tree. Raw DOM source is the thing to leave out. You control this because the API receives page content only in the tool results you send. Rendered text is still untrusted, and so are a tab's title and URL and a download's `url`, `path`, and `error`. In Claude's browser use tool (`browser_toolset_20260801`), those tab and download values travel in the `browser_state` block.